Catching mismatches after upgrading a React Native app built on the Zoom Video SDK takes five checks. A developer first compares the React Native wrapper's package version and its exported type signatures, then looks again at join config/property names and enum constants. The third check exercises the full lifecycle again, and the fourth confirms the event types that the app's listeners use. Smoke tests come last and must cover both iOS and Android. This sequence is the upgrade checklist in the "Version Drift" troubleshooting guide of the partner-built Zoom plugin for Claude, found in the anthropics/knowledge-work-plugins GitHub repository.